**Our CRM connector lives in a bundle. A new channel needs it. Do I still go to the connector's page and assign access like usual?**

No. In Claude Tag, a bundle holds access items such as connectors and repositories and supplies them to the places where it applies. When a bundle holds the connector that a Slack channel is missing, add the channel to that bundle's **Where it applies** list instead of using **Assign access** on the connector's page.

If you'd prefer not to change any access, you can move the work to a channel that the connector already covers. After a bundle change, check the result in a new thread, or ask Claude to use the CRM by name in an existing thread.